**The `n:<text>` filter in agent view (Claude Code v2.1.287)**

`n:<text>` is an agent view filter that finds sessions by name or by first prompt. Claude Code added it in v2.1.287 to agent view, the research-preview screen for background sessions. The release also defined how the list behaves while any filter is active: groups you collapsed expand to show their matches, and the first match is selected so that `Enter` opens it. To look for sessions matching "flaky":

```text
n:flaky
```